**Retries for `SessionStore.append()`**

`SessionStore.append()` belongs to the `sessionStore` option of the Claude Agent SDK for TypeScript, introduced as alpha in version 0.2.113 for mirroring session transcripts to external storage. Version 0.2.119 changed how its failures are handled: a failed append is retried up to 3 times with short backoff. If the retries do not succeed, the batch is dropped and `mirror_error` is emitted.